**Keeping a fetched claude.ai export after a failure**

There is a limit on how often you can fetch a claude.ai export by signing in, and Claude Desktop on third-party (3P) deletes the fetched export when you close the import wizard. Leave the wizard open after a failed import so that you don't lose it. As long as the wizard still offers **Import**, retry with that button. When you didn't fetch by signing in, or the button is gone, rerun the import through **Settings > Import & export**.